**`logging/setLevel` in legacy MCP**

`logging/setLevel` sets the log level for a whole session in legacy MCP, the protocol before the 2026-07-28 revision. The client sends it once, and from then on the server emits `notifications/message` at or above that level until the session ends. On a legacy connection, the MCP Inspector's **Logs** tab exposes this as a **Set Active Level** selector with a **Set** button. The Inspector repository's test server config `test-servers/configs/logging-legacy-http.json` reproduces the behavior.